**A partial cache loss with no workaround**

Several cache-breaking changes on the Claude API can be moved into a system message, but the loss of a thinking block cannot. Picture a long transcript whose twelfth message holds thinking that the receiving Claude model is unable to read. The API removes that block for the request, so cached messages differ from that position forward, while cached tool definitions and the cached system prompt are still valid. A history-editing check that results in `drop_block` has the same effect. Both are cases of a dropped thinking block.